Kwame leads a platform team that is planning next year's work. Several of the team's Model Context Protocol (MCP) servers push log lines to their clients over the protocol, and a colleague has heard that this mechanism is going away. Kwame needs to know whether it is already gone.

It is not gone, but it is deprecated. MCP's logging notification, with the method `notifications/message`, was deprecated as of protocol version 2026-07-28 under SEP-2577. The deprecation applies to both `LoggingMessageNotification`, the notification itself, and `LoggingMessageNotificationParams`, its params type. Both remain in the specification for at least twelve months, and the MCP deprecated features registry covers them.

For his roadmap, Kwame records twelve months as a minimum period rather than a fixed removal date, lists each server that sends `notifications/message`, and consults the deprecated features registry.